**Q: What contact info goes in a law enforcement records request to Anthropic?**

Three items cover it. First, give the name of the contact person handling the matter, such as the detective or investigator on the case. Second, give that person's phone number. Third, include the official law enforcement agency request email address.

These contact details accompany the rest of what Anthropic asks for: the agency's name and location, a description and matter type for the legal inquiry, relevant documentation such as a subpoena or warrant, and an NCMEC report identifier if applicable. The request is sent to Anthropic by email, and the sender must be a law enforcement agent authorized to gather evidence in connection with an official investigation.